On Bedrock, Vertex, and Microsoft Foundry, Claude Code's default Opus model moved from Opus 4.1 to Opus 4.6 in version 2.1.73. That release also gave users a way to point a model picker entry at a custom provider model ID, such as a Bedrock inference profile ARN. The setting that holds this mapping is called `modelOverrides`.